The Claude Marketplace lets customers buy agents and products, which Anthropic describes as Claude-powered software from other companies. Payment can come from a portion of the customer's committed Anthropic spend. In its September 23, 2026 announcement, Anthropic gave CrowdStrike, Cursor, Harvey, Legora, Lovable and Snowflake as examples of companies whose software can be bought this way.